**Shortest correct way to save Managed Agents output files to local disk in Python?**

Call `client.beta.files.download(f.id)` for each downloadable file, then `write_to_file` on the result. Build the destination from `f.id`. The `f.filename` value is untrusted, so it must not be used as a path, though you can print it as a label.

```python
import os

out_dir = os.path.join("results", session.id)
os.makedirs(out_dir, exist_ok=True)

files = client.beta.files.list(
    scope_id=session.id,
    betas=["managed-agents-2026-04-01"],
)
for f in files.data:
    if not f.downloadable:
        continue
    file_content = client.beta.files.download(f.id)
    out_path = os.path.join(out_dir, f.id)
    file_content.write_to_file(out_path)
    print(f.filename, "->", out_path)
```

This uses the beta files API of the Anthropic Python SDK with a Claude Managed Agents `session`. The `downloadable` check is there because the list also contains files you mounted.